Claude Tag receives its first task through Slack in two steps. The user first checks that Claude Tag has been added to their Slack channel. Once that is confirmed, the user sends Claude Tag a first message. Claude Academy walks through this in "Hand Claude Tag your first task", part of its material on building a human-agent team with Claude Tag.